**Q: How long should I block out for a blog post, an email, and some social posts?**

The campaign-plan skill in Anthropic's marketing plugin (in the anthropics/knowledge-work-plugins repository on GitHub) gives production timeline benchmarks for all three. A blog post takes 3-5 business days, which covers research, draft, review and publish. An email campaign takes 2-3 business days for copy, design, test and send. Social media posts are the quickest at 1-2 business days to draft, design and schedule. The benchmarks belong to the skill's guidance on content calendars, where the planning process works backward from milestones such as a launch date and asks what the production lead time is for each piece.